On her own laptop, a developer at a board-game publisher runs a small utility that has Claude check rulebook drafts for contradictions. Nobody else uses it. The utility prompts for a secret, and she considers borrowing the one from the team's server.

A personal Developer API key fits better, because Claude Platform recommends it for a tool that only you run. She creates a key in the Claude Console and sets **Linked account** to herself, which makes it personal. The key acts as her, with her roles, and works either in a single workspace or in the workspaces where her role allows API use. It stops working when she leaves or is removed from the organization.

If the utility uses the Python SDK, it reads the key from an environment variable:

```python
client = Anthropic()  # reads ANTHROPIC_API_KEY
```